**I read that the MCP tunnel Helm chart renews its server certificate daily. That covers my install too, right? I have `setup.enabled: false`.**

It doesn't. The daily certificate-renewal CronJob belongs to the programmatic-access mode of the Anthropic Helm chart for MCP tunnels (research preview on Claude Platform). Setting `setup.enabled: false` stops the setup component from running, leaves out the cert-renew CronJob, and means the chart makes no API calls at all. Renewal becomes your job: when the time comes, you sign a fresh server certificate using the private key of the CA you generated, `data/ca.key`. Store that key somewhere both durable and secure, because you will need it again for that signing step.